In the memo produced under the `dpa-review` skill, from the privacy-legal plugin of Anthropic's claude-for-legal repository, each core term of the Data Processing Agreement (DPA) follows a standard deviation-memo format. The entry covers what the counterparty's DPA says, what the team's playbook says, the gap, the risk and the proposed redline language, in a short self-contained block. A later section, "If they won't move", gives each issue's fallback from the config CLAUDE.md, or escalation routing if no fallback exists.